Microsoft Foundry deployments of Claude take the Claude API model ID as their default name, using the alias where the model has one. A Claude Haiku 5.5 deployment, for instance, defaults to `claude-haiku-5-5`. What a request sends is the deployment name. For model lifecycle, Foundry keeps to the same schedule as the Claude API.